"Which secret do I put in this environment variable?" asks a developer wiring a spending report into a dental-appointment reminder app. The report calls `/v1/organizations/cost_report`, and the only key at hand is the workspace key that the app uses for its Claude requests.

That key won't do. The cost endpoint and its companion, `/v1/organizations/usage_report/messages`, make up the legacy Usage and Cost API, which is part of the Admin API and requires Admin API credentials. Any one of three credentials is accepted:

* a Console Admin API key, which looks like `sk-ant-admin01-...`
* an access token with the `org:admin` scope
* a personal or service account key scoped to the organization

Keys scoped to a single workspace, workspace keys included, don't work. With an Admin API key, the request carries it in a header such as `x-api-key: $ANTHROPIC_ADMIN_KEY`.